# Memo: what we inherit if we drop the tool runner

**To:** agent team
**Subject:** replacing `tool_runner` in our Python browser-and-desktop agent

Our agent uses the beta browser and computer toolsets in Anthropic's Python SDK with Claude Opus 5.6. Today the SDK's tool runner drives the loop. `MyBrowser` and `MyDesktop` are our driver classes, and `messages` holds the user's task:

```python
with (
    MyBrowser(backend, url_policy=url_policy) as browser,
    MyDesktop(display, confirm=confirm) as desktop,
):
    runner = client.beta.messages.tool_runner(
        model="claude-opus-5-6",
        max_tokens=1024,
        tools=[browser, desktop],
        messages=messages,
        stream=True,
        run_tools_eagerly=True,
    )
    for stream in runner:
        print(stream.get_final_message())
```

One `with` statement holds both instances, `stream.get_final_message()` gives us each response, and `run_tools_eagerly=True` allows a call to start while the response is unfinished. Writing the loop ourselves moves three duties onto us.

**Dispatch.** For every call, we read its `toolset_name`, find the instance whose own `toolset_name` is the same, and answer with that instance's `tool_result`. A TypeScript version would use `toolsetName` and `toolResult` on the instance, still matching against the call's `toolset_name`.

**Failure tracking.** The runner confines a failure to one toolset: it skips the later calls to that toolset in the same turn and nothing more. Take a turn with a computer call, a browser call, and a second computer call. If the first one fails, the second computer call is skipped and the browser call is not. Our loop needs separate failure tracking for `browser` and `computer` in each turn. A single shared flag would wrongly skip the browser call.

**Skip replies.** A skipped call still gets an answer, and each toolset has its own text for it. We must send the browser's text for skipped browser calls and the computer's text for skipped computer calls.